**Briefing: How Supermetrics Accesses and Uses Claude**

**Platform choice.** Supermetrics, a marketing data company, shipped its MCP server, which supplies marketing data tools to AI assistants, across the major assistants. It put the most investment into Claude because the experience there matched how marketers work. Claude Cowork draws charts inline in a conversation, and Claude's connector marketplace had progressed enough for the team to build on it confidently.

**Models and access.** When Anthropic published its case study, Supermetrics reached Claude Sonnet 5 and Opus 5 through Google Cloud's Agent Platform. The company held zero-retention agreements with both its model and cloud providers.

**First test.** Supermetrics tried Claude on its own hardest internal problems first. The toughest was its monolith, years of accumulated code for realtime data crunching. CTO Duleepa Wijayawardhana reported: "We can now use Claude against a very custom monolith with a fair amount of accuracy." The CTO described Claude as reasoning over a sprawling code base in which a small change in one part might have unexpected effects elsewhere.

**Daily use.** Claude is used company-wide at Supermetrics:

- Claude Code is the engineering default.
- Cowork handles internal workflows, reporting and research.
- During an incident, engineers turn to Claude first, and it combs metadata and logs to find what broke and where.

**Stated rationale.** Wijayawardhana linked this internal use to the product sold to customers: "If we're asking marketers to trust AI with their decisions, we have to prove we trust it with ours first."